**`Claude Code found no open`**

`Claude Code found no open` comes from `/ship` or `/steward` on GitLab, Bitbucket, or Azure DevOps. It means that your branch needs exactly one open merge request or pull request, opened by the account that your saved token belongs to and not coming from a fork. If yours targets a different branch, type these two commands in order:

```
/ship stop
/steward origin/<branch>
```

In other cases, open a merge request or pull request into the branch that the message names, or close the extra ones so that a single one remains.